**Fetching a Bedrock memory version from the command line**

To read one recorded change to a memory from a shell, a developer using the beta Claude API on Amazon Bedrock sends a curl request to the regional host `bedrock.$AWS_REGION.amazonaws.com`, with the memory store ID and memory version ID in the path:

```bash
curl https://bedrock.$AWS_REGION.amazonaws.com/anthropic/v1/memory_stores/$MEMORY_STORE_ID/memory_versions/$MEMORY_VERSION_ID \
    -H 'anthropic-version: 2026-10-21' \
    -H 'anthropic-beta: managed-agents-2026-04-01' \
    --aws-sigv4 "aws:amz:$AWS_REGION:bedrock" \
    --user "$AWS_ACCESS_KEY_ID:$AWS_SECRET_ACCESS_KEY" \
    -H "x-amz-security-token: $AWS_SESSION_TOKEN"
```

Authentication comes from the AWS values `$AWS_ACCESS_KEY_ID`, `$AWS_SECRET_ACCESS_KEY`, and `$AWS_SESSION_TOKEN`, and the signing scheme is AWS SigV4. This command calls the Retrieve a Memory Version endpoint.